**`compaction.Content is not null`: a safe status expression (C#, beta)**

`compaction.Content is not null` evaluates to a boolean that tells whether compaction, a beta feature of the Claude API, succeeded, and it reveals nothing of the content itself. That matters because the `Content` of a `BetaCompactionBlock` in the Anthropic C# SDK can contain secrets and must be neither displayed nor logged. Printing the boolean is safe.

```csharp
if (block.TryPickCompaction(out BetaCompactionBlock? compaction))
{
    Console.WriteLine($"compacted: {compaction.Content is not null}");
}
```